Adding a credential to a Claude Tag bundle takes a POST to /v1/organizations/claude_tag/bundles/{bundle_id}/credentials, and the Anthropic Python SDK delivers the response as a `BetaClaudeTagBundleCredential`. The method that sends this request is `create(bundle_id, **params)`. It belongs to the beta resource `client.beta.organization.claude_tag.bundles.credentials`, which can also read, change, enumerate and remove credentials through `retrieve`, `update`, `list` and `delete`.

```python
# client: SDK client; params: request parameters
creds = client.beta.organization.claude_tag.bundles.credentials
new_credential = creds.create(bundle_id, **params)  # BetaClaudeTagBundleCredential
```